**Next Session and Previous Session (Claude Code VS Code extension)**

Next Session and Previous Session are commands in the Claude Code VS Code extension for switching between conversations. Next Session goes to the session below the current one in Session history, and Previous Session goes to the one above. Both require Claude Code v2.1.339 or later with the **New Look** setting on. New Look (`claudeCode.newLook`) changes the design of the chat panel and the sessions list.